**Q: Can I do the Docker Compose token switch for a Claude Enterprise MCP tunnel across two terminal windows, one to scale up and one to clean up?**

A: Use one shell for all steps, since later commands rely on the `OLD` and `NEW` variables. After storing the new connect token, run this in the deployment directory:

```bash
OLD=$(docker compose ps -aq tunnel-client)
docker compose up -d --no-deps --no-recreate --scale tunnel-client=2 tunnel-client
NEW=$(docker compose ps -aq tunnel-client | grep -v "$OLD")
```

`OLD` is captured before scaling and `NEW` after it. The `tunnel-client` service briefly runs two clients, and the second one reads the new token. Because of that extra client, the tunnel must be below its tunnel client limit before you begin.